**`stream.isSupportHDVideo()` in the Zoom Video SDK for web**

`stream.isSupportHDVideo()` is the check that gates HD capture in the pattern recommended by the Zoom plugin's Video SDK web troubleshooting guide, part of the anthropics/knowledge-work-plugins repository. Here `stream` is the media stream returned by `client.getMediaStream()` after `join()`. When the check returns true, the app calls `stream.startVideo({ hd: true })`; when it returns false, the app starts ordinary video. The guide lists three reasons quality can remain at 360p even with `{ hd: true }`: SharedArrayBuffer is unavailable, the browser lacks HD support, or network conditions hold it back.

```javascript
if (stream.isSupportHDVideo()) {
  await stream.startVideo({ hd: true });
} else {
  console.warn('HD not supported');
  await stream.startVideo();
}
```